**Q: What can the Python SDK do with service accounts? I need the usual create, read, update, delete set.**

A: You get create, read and update, but archive takes the place where you would expect delete. In the Anthropic Python SDK, the beta resource `client.beta.organization.service_accounts` works against /v1/organizations/service_accounts and has five methods: `create(**params)`, `retrieve(service_account_id)`, `update(service_account_id, **params)`, `list(**params)` and `archive(service_account_id)`. No delete method exists.

`update` is a POST to /v1/organizations/service_accounts/{service_account_id}, and `archive` is a POST to /v1/organizations/service_accounts/{service_account_id}/archive. `list` returns `SyncPageCursor[BetaServiceAccount]`, while every other method, `archive` included, returns a `BetaServiceAccount`. With `client` as your SDK client:

```python
accounts = client.beta.organization.service_accounts.list()
archived = client.beta.organization.service_accounts.archive(service_account_id)
```